A résumé-builder's internal tool stores only the IDs of messages that Anthropic flags and fetches the text whenever a reviewer clicks. The developer assumed that the text would stay available for as long as the review was still pending.

That assumption is wrong for the Safety Cases API (beta, part of the Compliance API). Flagged messages listed in a Safety Case expire. Each read reports the deadline in `content_expires_at`, which falls no more than 28 days after the message's own `created_at`. The clock runs from the message, and a case that is still open adds no time. A message can also become unreadable earlier than the reported time.

```json
"created_at": "2026-11-23T17:58:12.482913Z",
"content_expires_at": "2026-12-21T17:58:12.482913Z"
```

The tool should fetch and save every message the moment the Safety Case arrives, then show reviewers the saved copy.